# Decision guide: is AI Fluency for students the right course?

AI Fluency for students is a Claude Academy course, listed as 3 hours long with 1 quiz, that builds AI fluency skills for learning, career planning and academic success through responsible AI collaboration. The situations below show when it fits.

**You are a student who wants to learn better with AI.** The course fits. It teaches you to tell apart two uses of AI: having it do work for you, and using it to genuinely learn. AI is treated as a thinking partner that strengthens your learning and career development while your critical thinking and creativity remain your own.

**You are preparing for a job search.** The course fits here too. It covers career exploration, improving a CV or resume, and interview practice with AI, and it teaches you to keep your authentic voice in each of them.

**You want a thorough grounding in AI Fluency concepts.** Start elsewhere. The student course covers the foundations only lightly, and participants who want deeper understanding should finish AI Fluency: Framework & Foundations before beginning it.

**You want AI to take over your thinking.** This is a poor match, because the course is built around AI enhancing your own work rather than replacing it.

**You want both depth and student applications.** Take the two courses in order: AI Fluency: Framework & Foundations first, then AI Fluency for students.